`us-east-2` is the AWS region that gives the lowest latency for an AWS KMS key used with Claude customer-managed encryption keys (CMEK). It is a recommendation and not a requirement, because the key can be created in any AWS commercial region. The region is chosen at creation: by switching to it in the AWS KMS console, or by passing `--region` to `aws kms create-key` in the AWS CLI.